Three weeks after a translation agency unhooked its Amazon S3 bucket from all of its Claude Platform workspaces, a developer still checks the status daily, expecting it to clear.

It won't clear on its own. With customer-owned storage for Enterprise Frontier Safeguards (EFS), a beta feature, a bucket taken off every workspace appears as **Draining** under **Storage destinations** on the Claude Console's Data retention page. For as long as it shows that status, the agency has to keep the bucket and Anthropic's access to it, including its versioning, lifecycle rules, KMS key, and IAM roles.

To retire the bucket, the developer ends **Draining** by deleting the storage destination. Anthropic's access comes off only after that delete finishes, or when the Anthropic account team says to remove it. Claude Platform on AWS is an exception: a storage destination that a workspace has used can't be deleted there.